To let Claude call a private MCP server while testing locally, the shortest path, according to Anthropic's mcp-tunnels plugin, is an Anthropic-operated MCP tunnel run under Docker Compose with credentials supplied by hand. The plugin, found in the anthropics/claude-plugins-official repository, automates the MCP tunnels quickstart for this case from start to finish. It places the deployment in `./mcp-tunnel` unless the user passes another path. The command that does this is:

```
/create-docker-mcp-tunnel [deployment-dir]
```